**CMEK prerequisites for a Claude Platform workspace: which retention setup, and is it reversible?**

The workspace must be in one of two configurations before you can attach a customer-managed encryption key (CMEK):

- **Standard data retention**, which keeps data for 30 days.
- **Enterprise Frontier Safeguards (EFS)**, which is in beta. EFS is zero data retention (ZDR), and it writes the workspace's Sealed Safety Data to storage that you own.

A workspace on legacy zero data retention (Legacy ZDR) doesn't qualify. As for reversibility, attaching the key is a one-way step for that workspace's retention: afterward, you can't turn data retention off there. Getting back to a workspace that doesn't retain data means creating a new one and moving your traffic to it.